The veloVI troubleshooting table, found in the RNA velocity reference of the scvi-tools skill in Anthropic's bio-research plugin, pairs each issue with a cause and a solution. For "No velocity signal" it gives low unspliced counts as the cause and advises checking sequencing depth and using kb-python, a tool that generates spliced and unspliced counts. For "Reversed direction" the cause is wrong root assignment, and the solution is to set the root cells manually.